# Runbook: re-checking end customers against a new ZDR eligibility list version

Use this procedure when your company offers zero data retention (ZDR) to its own customers ("end customers") and wants to know whether Anthropic's eligibility list has changed. The list requests are a beta that works only on the Claude API. A company on a cloud platform runs them from its organization on the Claude API.

**1. Look up the newest version.** This request and the download both need the `platform-efs-attestation-2026-11-05` beta, which the Python SDK and the CLI add for you.

```python
client = anthropic.Anthropic()

page = client.beta.user_profiles.eligibility_lists.list(
    policy="efs_edc_20261119",
    limit=1,
)
version = page.data[0]
```

The entry has the `type` `eligibility_list`, plus `id`, `policy`, `file.size_bytes`, `file.sha256` and `created_at`. An empty `data` list is a matter for your account team.

**2. Download only if the `id` is new.** One download per version serves every end customer.

```python
file = client.beta.user_profiles.eligibility_lists.download(version.id)
file.write_to_file("eligibility_list.csv")
```

**3. Verify the file.** Compare its byte count with `size_bytes` and its SHA-256 hash with `sha256`. A difference in either one means fetching the entire file again.

**4. Re-run the companies that had no match.** A domain match counts when the legal name on the list is the company holding the agreement with you. A match on legal name only counts after you verify the same thing. Companies that still don't match aren't eligible through the list, though criteria that Anthropic approved in writing can still apply.

**5. Log and act.** Store the version ID, date and result per end customer. A match switches nothing on: you still mark the end customer as eligible, which needs that ID, and separate their traffic. The end customer takes no action.

Without API access, ask your account team for the file and for its version ID.